**Practice problems: Claude prompt-cache hit rate when no usage data was kept**

The TTL (time to live) values of 60 and 300 seconds below are invented for easy arithmetic. A real analysis uses each cache TTL that the platform offers.

**Problem 1.** An application sent Claude API requests with a shared prefix at seconds 0, 40, 90, 150, 400, 430, 900 and 960. Estimate the hits at a 60-second TTL.

*Answer.* Timestamps are available, so simulate a TTL walk. Sort them and count a hit whenever the gap to the previous request is <= the TTL. The gaps are 40, 50, 60, 250, 30, 470 and 60, which gives five hits in eight requests. The request at second 150 counts even though it arrives long after second 0, since each read refreshed the entry.

**Problem 2.** How much could a 300-second TTL add?

*Answer.* Repeat the walk with the longer duration. The 250-second gap now qualifies, for six hits. The difference between the two runs, one request in eight, is the ceiling of the longer-TTL lever on this traffic.

**Problem 3.** Another application knows only that it sends 1,728 requests a day. Estimate its hit rate at 60 seconds.

*Answer.* With aggregate volume alone, fall back to Poisson arrivals: hit rate ~ `1 - e^(-lambda·TTL)`, with lambda in requests per second. Here lambda is 1,728 / 86,400 = 0.02, and `1 - e^(-1.2)` is about 0.70.

**Problem 4.** Why not compare the average gap with the TTL?

*Answer.* That comparison ignores burstiness. In Problem 1 the average gap is about 137 seconds, which suggests constant misses at 60 seconds, yet the walk found five hits. Both the walk and the Poisson formula are better estimates.